**I'm new to this and just connected Canva to Anthropic's small-business plugin. The canva-creator skill came back with `PERMISSION_DENIED`. Did I do something wrong, and how does it get fixed?**

The canva-creator skill's Canva Connect API reference gives two causes for `PERMISSION_DENIED`: a scope is missing, or your Canva account is on the wrong tier. A scope is one of the OAuth permissions attached to the connection, such as `asset:write`. The tier is your Canva plan: Free, Pro, Teams or Enterprise.

The skill tells Claude to check the tier and ask you to reconnect Canva with the correct scopes. The tier matters because some features are limited by plan. The reference marks reading and autofilling brand templates, along with the `brandtemplate:content:read` scope, as Enterprise only.